To save a database column, a developer of a container-scanning product thinks about storing only the token from an Anthropic enrollment link and gluing the address back together when the page renders.

An enrollment link sends an end customer to the Verification Portal to link their user profile. On the Claude API, `POST /v1/user_profiles/{id}/action_urls` returns it in this shape:

```json
{
  "type": "user_profile_action_url",
  "url": "https://portal.anthropic.com/enroll?enrollment_token=...",
  "expires_at": "2026-03-15T11:00:00Z"
}
```

`type` is `"user_profile_action_url"`, `url` is the link, and `expires_at` is the time it stops working. The URL must not be parsed or built by hand, because its format can change and reassembly code could then produce broken addresses. The developer passes `url` to the customer exactly as returned and reads the deadline from `expires_at`.